**Where an assistant turn begins and ends**

"Assistant turn," for thinking with tool use in the Claude API, covers a whole tool loop regardless of how many requests it needs. Take a user who asks about the weather in Paris. Claude calls `get_weather`, the application replies with a user message holding the tool result, and Claude gives the final answer. That sequence is one turn made of two requests. The message with the tool result continues the turn, and the turn closes only when Claude delivers its full response.